A restaurant group's lawyer hears from a line cook that the shift schedule was changed by text message, but nobody has produced the texts. He wants a note that says what is missing, who mentioned it and where to get it. The internal-investigation skill in the employment-legal plugin of Anthropic's claude-for-legal repository calls this an evidentiary gap and records it in the following form:

```yaml
- gap_id: [auto-increment]
  description: "[what document/source should exist but hasn't been found]"
  identified_from: "[which log entry or account raised this]"
  source_to_obtain: "[where to get it]"
  priority: [high / medium / low]
  status: open
```

Here `description` would name the missing texts, `identified_from` would point to the cook's account, and `source_to_obtain` would say where they can be collected. The gap carries a high, medium or low priority and is entered with status open.